A controls engineer has years of logged plant data and a wish for lines that correct themselves, but nothing that can interpret so much tangled information. TAMKO Building Products was in that position. In 2022 the shingle manufacturer set a goal of plant processes that largely run themselves: a process is started, and it adjusts and corrects itself toward its target. CEO David Humphreys told Anthropic that TAMKO already had years of data and the discipline to use it, and that the gap was an engine able to make sense of data that complex. He said that when he saw what large language models could do in early 2024, he knew they were the missing piece.